**Finding the redirect URI to register for browser use**

Registering a redirect URI for browser-based testing of an MCP server calls for the exact string the client will send. That string depends on the address in the browser, because `/oauth/callback` is appended to the page's origin, so `localhost` and `127.0.0.1` give two distinct URIs. With default settings it comes out as `http://127.0.0.1:6274/oauth/callback`, handled by the app server's existing HTTP listener. In the MCP Inspector web client, Server Settings displays the current value for copying in its **Redirect URI** field.